HIPAA readiness, when turned on for an organization, prevents that organization from getting Enterprise Frontier Safeguards (EFS, in beta). On Claude Platform, accepting the terms gives EFS access only to organizations that don't process protected health information (PHI), and holding a Business Associate Agreement (BAA) with Anthropic leaves that rule as it is. With a BAA, EFS is also not currently available on Amazon Bedrock or on Claude Models on Google Cloud (Google managed).